**First fix the minimum score, then start at the top left**

Before any cell is run, decide the lowest quality that the Claude app can accept and record it. Then arrange candidates with capability-ordered model tiers down the side and effort increasing from left to right. Configurations good enough to pass gather toward the upper right, and the least costly of them lies close to the lower-left edge of that group. Beginning in the top-left corner and tracing the edge finds it. The recorded minimum is the pre-registered quality floor, and the tracing procedure is the staircase walk.